**Q: I assumed Zoom's Team Chat API and Chatbot API were two routes to the same result, so I can start with either one and swap later. Correct?**

No. According to the `build-zoom-team-chat-app` skill in the partner-built Zoom plugin for Claude, Zoom Team Chat has two integration types that are "not interchangeable." The Team Chat API is the user type, which posts as a real authenticated user. The Chatbot API is the bot type, which posts under a bot's identity. Each has its own authentication method, scopes and endpoints. The skill flags this as critical reading and warns: "If you choose the wrong type early, auth/scopes/endpoints all mismatch and implementation fails." Decide whether messages should come from a person or from a bot before setting up authentication.